Rung 3 of the quote-build hours ladder (Claude for Manufacturing plugin) covers hours derived from a part's geometry estimate, and its range follows a fallback order. Where both the CAM path (toolpaths timed in Fusion) and the feature path (cut times calculated from cutting data) ran, the two results bound each other. Failing that, the spread in the cutting data table is used if the table gives one. Failing both, the range is a single point. Rung 4, first principles, takes whatever range its stated assumptions produce, and it names each assumption.